**Which credential does claude.ai actually use to read our plugin repository? Does it depend on where we host it?**

It does. Organization sync, which distributes an organization's plugins from a Git repository on claude.ai, uses a different connection per host:

* **github.com**: the Claude GitHub App, installed while you set up the sync
* **A GitHub Enterprise Server host**: your organization's GitHub Enterprise App
* **gitlab.com or a self-managed GitLab instance**: the access token stored in your organization's GitLab configuration for that host; these configurations are in public beta

So the two GitHub options rely on an app, while both GitLab options rely on a token. In every case sync reads the repository's default branch, and members' own Git credentials aren't used.